A description of 300 characters on a workflow run in Claude Managed Agents (beta) is shortened to 256, and a run or phase name longer than 64 characters is shortened to 64. No setting changes either length. The same is true of the caps on threads and open runs, and the server applies further restrictions beyond the ones given as numbers. All of these are the server-set limits of dynamic workflows, the feature through which an agent starts runs for many-piece work.